Nadia, a blind QA engineer, hands Claude Code a slow test run and switches to her email. Every minute or so she flips back to the terminal to hear whether anything has happened, and once she found a permission question that had been waiting a long time.

In Claude Code's screen reader mode (version 2.1.181 or later, started for one session with `claude --ax-screen-reader`), a terminal bell does this watching for her. The bell is the terminal's own alert sound, and it plays at three moments: when Claude finishes a reply, when a permission prompt appears, and when a long-running tool finishes. If Nadia hears nothing, she should look at the bell setting in her terminal application, since some terminals leave the alert sound off by default.